`Bash(git commit *)` is the only `--allowedTools` rule that Claude Code needs to commit staged changes in a non-interactive `claude -p` run. The `--allowedTools` flag lists what Claude may use without a permission prompt. No rule is required for `git diff --staged`, because it is a read-only command that Claude can run without one.

```bash
claude -p "Look at my staged changes and create an appropriate commit" \
  --allowedTools "Bash(git commit *)"
```